**`setRawDataResolution` values**

`setRawDataResolution(...)` sets the resolution of raw video in the Zoom Meeting SDK for Windows. It takes a `ZoomSDKResolution` value. The Windows reference in the partner-built Zoom plugin, part of Anthropic's knowledge-work-plugins repository, lists five available values, running from 160x90 at the low end to 1920x1080 at the high end:

```cpp
videoHelper->setRawDataResolution(ZoomSDKResolution_90P);    // 160x90
videoHelper->setRawDataResolution(ZoomSDKResolution_180P);   // 320x180
videoHelper->setRawDataResolution(ZoomSDKResolution_360P);   // 640x360
videoHelper->setRawDataResolution(ZoomSDKResolution_720P);   // 1280x720
videoHelper->setRawDataResolution(ZoomSDKResolution_1080P);  // 1920x1080
```